The on-call dashboard of a bike-share operator shows a single counter labelled "Claude failed". Staff can't see whether the Java service was being throttled or asked for something that doesn't exist, so each alert starts with digging through logs.

Typed exceptions give the service a way to tell these cases apart. The Claude API Java SDK groups them in `com.anthropic.errors`, and the package includes `RateLimitException`, `NotFoundException` and `AnthropicServiceException`, among others.

```java
import com.anthropic.errors.RateLimitException;
import com.anthropic.errors.NotFoundException;
import com.anthropic.errors.AnthropicServiceException;
```

The developer wraps the Claude call in a `try` block and gives each exception type its own `catch` clause, which increments its own counter. The dashboard then reports rate-limit failures and not-found failures on separate lines. Those three classes are only part of the package, so it is worth browsing for others that the service should count.